The `crm-autopilot` skill in Anthropic's small-business plugin tells Claude not to paste a full email thread into the body of a HubSpot activity. Its reasoning is that activities are for fast scanning and are not a transcript archive. It asks for a short summary of about three sentences that names the decisions, the numbers and the next step. Its Good example: "Sarah confirmed scope for Q2 expansion — 50 seats, USD 18K ACV, start date June 1. She'll send the signed SOW by Friday. No open questions."